**Q: All my sample chats for our Claude support bot are variations on "tell me about product X." What range does Anthropic's own example cover?**

It spreads wider than that. The Acme Insurance customer support agent, Anthropic's Python example for the Claude API, has five sample interactions, and each handles a different task:

1. A customer asks for commercial insurance, and the assistant explains that Acme doesn't offer it.
2. A customer asks when the business is open and gets the hours.
3. A shopper hears what car insurance includes.
4. Someone asks about electric car insurance and gets a description.
5. A customer requests a quote, and the assistant starts collecting details.

Only two of the five are product descriptions. The other three show a polite decline, a basic company fact and the opening of a quote.